**Claude Tag started returning "request blocked: this credential's audience isn't registered as a gateway for this organization". The connection is still in our bundle, so what changed?**

Someone removed the gateway from the **Gateways** table on the **Federated agent access** page. Removing a gateway leaves its connection in the bundle, but Claude can't get a token for an address that isn't registered, so requests fail with HTTP 403.

To keep the gateway, click **Connect a gateway** in the **Gateways** section and enter the same address. Registering it again restores the existing connection. To drop the gateway, delete the connection from its bundle. Changing federated connections needs an organization Owner, or an admin with full Claude Tag management permission.